**I'm starting a brand-new app on Claude with no cloud contracts tying me down. Should I call Anthropic directly or go through AWS, Google Cloud, or Azure?**

Go direct. The first-party Claude API, the RESTful API at `https://api.anthropic.com`, is the best fit for new integrations. It gives you direct access to the latest Claude models and features, and Anthropic handles both your billing and your support. It is also the route to pick when you want full feature access or a direct relationship with Anthropic. The cloud platforms are a better match for existing cloud commitments, specific compliance requirements, or consolidated cloud billing, and what they support varies from one platform to the next.